Status, timestamps, policy categories, and any enforcement action taken are recorded alongside identifiers in one kind of item that your team reviews under Anthropic's Enterprise Frontier Safeguards, a beta feature. The item also carries references to related Transcripts (readable copies of prompts and responses), but no prompt or response text of its own. This item is the Safety Case.